**Anthropic managed (Data retention option)**

**Anthropic managed** is an alternate label for the **Standard data retention** option, meaning 30-day retention, on the Claude Console Data retention page. Some organizations see it, including those approved for Enterprise Frontier Safeguards. The steps are the same under either name. After saving the option for a workspace and accepting the retention terms, reload the page and check that it's selected. That workspace's requests to Covered Models, the Claude models that require 30-day retention such as Claude Opus 5.6, then succeed.